The SSE event stream of a Claude Managed Agents session begins at the moment of connection, with no catch-up on earlier events and no snapshot of current state. To see everything that a message triggers, the client must already be connected when it sends that message. In TypeScript, using helpers where `openStream` connects and `sendMessage` posts the user's text:

```ts
const stream = await openStream(sessionId);
await sendMessage(sessionId, text);
```

Connecting before sending is known as stream-first ordering.